"The booking page is confusing and I never know if it went through." That is all a customer told Maren, who builds the website for a chain of yoga studios. When she forwarded the remark to an AI assistant, it returned changes that had little to do with the real trouble.

What Maren needs is the Description Chain, a method taught in the Claude Academy course AI Fluency for Builders. It translates a messy user need into a precise instruction that AI can act on. It belongs to Description, one of the four competencies of the 4D Framework together with Delegation, Discernment and Diligence. She will find it in the module named The 4D framework for builders, whose 2 lessons apply Delegation and Description to real builder tasks. The course examples use Claude.ai, but she can practice with any AI assistant.